**Q: Midway through a session my agent adds a new tool definition. That was fine on Claude Fable 5.1, so why does Claude Fable 5.2 reject the next call?**

Adding the definition changed `tools`, and that fails the Claude API's prefix check. The check tests whether anything ahead of a thinking block (the model's reasoning returned in an earlier turn) has changed since the model produced that block. It covers three things: the `system` prompt, the `tools`, and every earlier message.

On Claude Fable 5.2 and Claude Mythos 5.2, a request that fails the check gets a 400 error with this message:

```
The block is bound to a different conversation
```

This is a breaking change from Claude Fable 5.1. Rewording the system prompt or editing an old message triggers the same error.